A shift supervisor arrives to find the morning numbers printed in the conversation and the dashboard still showing yesterday. He wonders whether the run failed. The morning-plant-pulse skill in the Claude for Manufacturing plugin (a reference implementation, not actively maintained) publishes its dashboard through the `Artifact` and `ArtifactData` tools. When those tools are unavailable, including on an unattended run, the skill tells Claude to give the page in the conversation with its placement line, which reads "save it over yesterday's", and the words "the dashboard was not updated." The day record, the skill's per-day summary of production, still appears in the structured output, marked not stored. In this situation the skill forbids Claude from saying "updated," "scheduled" or "shared," so the supervisor is never told a publish happened when it did not.